An application on Amazon Bedrock `bedrock-runtime` that wants summaries written while its conversation carries on has to use the InvokeModel API and put the beta in the body of the request. The same capability is in beta on five other surfaces: Microsoft Foundry, Claude Models on Google Cloud (Google managed), Claude Platform on AWS, Amazon Bedrock and the Claude API itself. The feature is background compaction, also known as async compaction, and the beta value that it uses is `compact-2026-09-04`.